The maintainer of a city library's reading-list builder on Azure decodes a Microsoft token and finds `ver` set to `1.0` and a sender address on `sts.windows.net`. His setup notes, copied from another team, say to register a `login.microsoftonline.com` address so that the app can reach Claude.

Those notes fit v2.0 tokens. In Workload Identity Federation, the federation issuer is the record of who signs the tokens that Anthropic accepts, and its URL must be registered exactly as the token's `iss` claim carries it. A v1.0 Microsoft Entra token has this issuer, trailing slash included:

```
https://sts.windows.net/<TENANT_ID>/
```

In the Claude Console, he opens the Workload identity page, clicks **Connect workload**, and selects the **Microsoft Entra** tile. In the **Token issuer** selector he chooses **v1 (sts.windows.net)** instead of **v2.0 (login.microsoftonline.com)**. The selector defaults to v1.